**Writing an incident runbook: how long a grace period should I assume after revoking the worker key?**

*I'd pencilled in "wait for the revocation to propagate" for our self-hosted Claude Managed Agents (beta) worker. What number goes there?*

Drop that step. Revocation of `ANTHROPIC_ENVIRONMENT_KEY`, the environment service key that your worker uses to poll the work queue and submit results, is validated on every request. The revoked key therefore fails on the worker's very next call.

That affects your own worker too, so the runbook should pair the two actions: revoke the suspect key and generate its replacement right away. Trigger the runbook as soon as you suspect a leak, since Anthropic can detect anomalous usage patterns but cannot know that the key was compromised.